`role_type`, a claim in the Zoom Video SDK JWT, entirely determines whether a user is host or co-host. Runtime API calls play no part in that status, according to the authorization reference in the partner-built Zoom plugin for Claude. For that reason the reference says there is no need to call `makeHost()` or `makeManager()` and directs developers to set the role in the token instead.